When frontier models improve, a security platform built on them can be designed to improve in step. Anthropic's customer case study attributes that design goal to the architecture of Kai, a cybersecurity startup in North America: progress in frontier models is meant to carry the platform's capabilities forward with it. Kai's product is an AI-native platform for autonomous defense that relies on Claude to analyze inconsistent findings and extract insights from unstructured data.